**`claude-opus-5-5-fast` on Microsoft Foundry**

`claude-opus-5-5-fast` is the model that runs Claude Opus 5.5 in fast mode for self-hosted Claude Managed Agents on the `foundry` inference provider. Deploy it in Microsoft Foundry under that exact name. Next, add its ID to the server's YAML settings file and apply the change:

```yaml
models:
  settings:
    claude-opus-5-5-fast: {}
```

Finally, set each agent's model to `claude-opus-5-5-fast`. The agent's `speed` field (`Speed` in the C# and Go SDKs) stays unset.